**Repairing a plugin whose dependencies are missing**

Marta, a front-end developer, has a Claude Code add-on that relies on a second add-on she never got. Reinstalling only told her "already installed", so she tracked down the missing piece by hand.

Claude Code's plugin system learned to fill such gaps in April 2026. In 2.1.117 (April 22, 2026), `plugin install` on an already-installed plugin began installing any missing dependencies instead of stopping. In the same release, `claude plugin marketplace add` began auto-resolving missing dependencies from configured marketplaces, the catalogs that plugins come from, and dependency errors began saying "not installed" with an install hint.

Version 2.1.116 (April 20, 2026) had already made `/reload-plugins` and background plugin auto-update install missing dependencies automatically, drawing on marketplaces the user had already added. Marta can rerun the install or type `/reload-plugins`.